If the Compliance API's key set omits a key that Anthropic lists as signing today and that your verifier must demand, you cannot simply skip that key. The fresh checkpoint is refused. The same outcome follows when such a key's signature line is absent or invalid, and when the list of demanded keys turns out empty, as it does for a verifier supporting none of the algorithms. These three cases are the grounds for rejecting a newly fetched checkpoint during signature verification of the beta Access Transparency transparency log.